**Introduction to Model Context Protocol**

Introduction to Model Context Protocol is a Claude Academy course about MCP, the protocol named in its title. Learners build MCP servers and clients from scratch, and the SDK used is the Python SDK. The course covers MCP's three core primitives: tools, resources, and prompts. It contains 10 lessons and 1 quiz and takes about 1 hour. On the Claude Platform page it belongs to the "Start here" group.